A device-management engineer's report on the migration from a cloud provider to Claude Enterprise shows blank rows for a dozen employees. Her script compares the company's organization ID with Claude Desktop's `history-import-status.json`, the per-user status file written by version 4.16336.0 and later.

She should first check how she matches. Entries sit under `imports`, and each gives its `account` and `organization` IDs in lowercase, so her comparison should use the lowercase ID. Claude Desktop adds an entry when a Claude account signs in to the organization in that Windows, macOS or Linux user account.

If no entry carries her organization ID, there are three explanations. The user hasn't signed in to the organization yet, Anthropic has paused the migration, or something stopped the migration from running, such as `importThirdPartyHistoryIntoOrgUUID` not arriving as a device policy. The app's `main.log` usually gives the reason when nothing migrates.